**My MCP tool lists records and some datasets are huge. How should I handle paging?**

The best practices reference in Anthropic's mcp-builder skill, part of the anthropics/skills repository, covers tools that list resources. Always respect the `limit` parameter, implement `offset` or cursor-based pagination, and return metadata: `has_more`, `next_offset` or `next_cursor`, and `total_count`. Never load all results into memory, which matters especially for large datasets. Pick a reasonable default limit; 20-50 items is typical. Its example response looks like this:

```json
{
  "total": 150,
  "count": 20,
  "offset": 0,
  "items": [...],
  "has_more": true,
  "next_offset": 20
}
```